Whenever Claude Code hands part of a job to a helper, Sofia, a backend tech lead, wants to know what the helper was told to do and what kind of helper it is. So far she has been copying this out of the terminal.

Those helpers are subagents, and Claude Code spawns them with the `Agent` tool. A `PreToolUse` hook, which runs before a tool call, can match `Agent` and read `tool_input`. The `prompt` field is the task to perform, and `description` is a short description of it. `subagent_type` names the type of specialized agent, such as `"Explore"`. An optional `model` alias, such as `"sonnet"`, overrides the default model.

```json
{
  "hook_event_name": "PreToolUse",
  "tool_name": "Agent",
  "tool_input": {
    "prompt": "Find all API endpoints",
    "description": "Find API endpoints",
    "subagent_type": "Explore",
    "model": "sonnet"
  }
}
```